**Code review: an agent inventory script using the `ant` CLI**

The script under review uses the Anthropic CLI (`ant`) to save the ID, name and model of at most 20 agents:

```sh
ant beta:agents list --limit 20 --transform '{id,name,model}' --format yaml > agents.out
```

**Comment 1: `--limit` doesn't cap the result.** List endpoints in `ant` paginate automatically, and `--limit` sets just the size of each page that the server returns. The flag that bounds the total is `--max-items`.

**Comment 2: switch `yaml` to `jsonl`.** Another script parses `agents.out`. As of `ant` 2.17.0, lists and streams in `yaml` come out as a single YAML list, which differs from earlier versions, so the file's shape would depend on the installed release. Scripts should take lists and streams as `jsonl`.

**Comment 3: the transform is correct.** `--transform` evaluates a GJSON path against the response, and for a list endpoint it does so once per item. That is why `{id,name,model}` refers to the fields of an agent. Had the format been `raw`, the path would have been evaluated against the page as a whole.

**Comment 4: no header is missing.** A reviewer asked where `anthropic-beta` gets set. Agents are a beta resource, along with sessions, environments, deployments, vaults and memory stores, and `ant` sends the right header for anything under `beta:`. The `--beta <header>` flag is needed only for an override.

Revised version:

```sh
ant beta:agents list --max-items 20 --transform '{id,name,model}' --format jsonl > agents.out
```